**`events.list(...).auto_paging_each` as step two of a Ruby reconnect**

`client.beta.sessions.events.list(session.id).auto_paging_each` pages through the history of a Claude Managed Agents (beta) session. During a reconnect it runs after `stream_events` has opened and begun buffering, and before the live tail, which skips IDs already collected. Paused calls still need answers, including any historical `ask` lacking both a confirmation and a result.

```ruby
require "set"

stream = client.beta.sessions.events.stream_events(session.id)
seen_event_ids = Set.new
client.beta.sessions.events.list(session.id).auto_paging_each { |past| seen_event_ids << past.id }

stream.each do |event|
  next if seen_event_ids.include?(event.id)
  seen_event_ids << event.id
  # handle event
end
```